A Go report at a ride-hailing cooperative flags every one of Claude's website rules as "has extra condition", even the plainest ones, because the check was ported from Python code that compared against `None`. The rules are domain entries from the Claude Tag API, a beta for Claude Enterprise organizations. An entry in a response has `match.condition`, a string with an extra condition on the request written in Common Expression Language (CEL).

When there is no condition the value is `null`, and each SDK shows that in its own way. Go gives `""` in `Match.Condition`, so the report should test for an empty string. Python and Rust give `None`, Ruby gives `nil`, and Java gives `Optional.empty()`. C# also names the field `Match.Condition`, and Rust names it `request_match.condition`.

The report can display conditions but can't offer to write them, since the API can't set this field.